Upgrades of the Claude Enterprise MCP tunnel stack need preparation in two kinds of deployment. If you run the stack from a private registry, copy the new images there before each upgrade. If you built images for a forward proxy, meaning images with that proxy's certificate authority (CA) added, build them on the new release and pin their digests beforehand. The rebuild is necessary because an upgrade keeps the digests that you pinned earlier. A deployment that does both has both jobs to finish first.